Nightly summaries of support calls cost more than forecast at a broadband provider. Each Batch API request to Claude Haiku 5.5 combines a cached 85,000-token product manual with about 25,000 tokens of fresh transcripts, and the forecast treated only those 25,000 as the prompt.

Claude Haiku 5.5 is priced by prompt length, and a request whose prompt is over 100,000 tokens pays higher prices. Prompt length means every input token in the request, including tokens read from the prompt cache and tokens written to it. These requests measure about 110,000 tokens, so they fall in the upper tier.

Batch prices for Claude Haiku 5.5 are $0.05 input and $0.25 output per million tokens up to the threshold, and $0.25 input and $1.25 output above it. Trimming the manual or sending fewer transcripts per request keeps the total at or under 100,000.